**Why listed memories show `"content": null` on Amazon Bedrock**

A plain List Memories request in the Claude API beta on Amazon Bedrock returns each memory with `content` equal to `null`. This comes from the default view, `basic`. To receive the content in the listing, add `view=full` to the query string and expect no more than 20 items per page. The setting responsible is the optional `view` query parameter.